A chemistry-lab inventory assistant serves a university that stores its Claude safety data in its own Google Cloud Storage bucket. The university's IT contact assumes that an email will arrive if anything needs an answer, and that the vendor will reply for them.

Neither assumption holds under Enterprise Frontier Safeguards (EFS) on Claude Platform. When a customer holds the bucket, Anthropic doesn't notify that customer of a Safety Case, which is the EFS item that calls for a response. The vendor can't respond on the customer's behalf either.

The vendor needs to tell the university to do two things itself: set up alerts for new files in the bucket, and answer a Safety Case with a response file. On Google Cloud Storage, that file goes in the customer's own folders. A customer on Amazon S3 also sets up alerts and answers with a response file.